Questions about account balances and positions can be asked in a Claude chat once a Webull account is connected through the Webull plugin from the Claude marketplace. The plugin includes three account tools whose names share the prefix `get_account_`. Their endings refer to the balance, the list and the positions, which gives the full names `get_account_balance`, `get_account_list` and `get_account_positions`.